**The RBACRole object**

RBACRole is the object that represents one role in the `data` array of the Claude API's List RBAC Roles response (`GET /v1/organizations/rbac_roles`, Claude Enterprise organizations only). It has six fields:

- `type`: always `"rbac_role"`.
- `id`: the role's ID.
- `created_at`: an RFC 3339 datetime string for when the role was created.
- `display_name`: the role's name.
- `source`: whether the role is built-in or custom.
- `updated_at`: an RFC 3339 datetime string for when the role was last updated.